**The upsertRule input in tres-erp-rule-suggestions**

upsertRule is the mutation that the TRES Finance plugin's tres-erp-rule-suggestions skill calls via MCP to apply an ERP rule. Its input has six fields: `type` (for example "CUSTOM_RULE"), `identifier`, `name`, `accounts`, `filters` and `isIgnore`. Inside `accounts` are seven keys, each either null or an object with `name`, `value` and `type`:

```json
"accounts": {
  "inventory": {"name": "Digital Assets", "value": "uuid", "type": "asset"},
  "income": null,
  "expense": null,
  "fee": null,
  "gain": null,
  "loss": null,
  "unrealizedGainLoss": null
}
```